Wanting a tidier folder name for his saved conversations, a game developer launched `CLAUDE_CODE_PROJECT_DIR_NAME=work claude`. No `work` folder appeared, and his transcripts kept landing in the directory named after his working path.

Claude Code ignores `CLAUDE_CODE_PROJECT_DIR_NAME` when `CLAUDE_CONFIG_DIR` is unset. The first variable, which requires Claude Code v2.1.234 or later, chooses the name of the directory for a session's transcripts and auto memory. The second moves storage off `~/.claude`.

The restriction exists because the chosen name doesn't vary with the working directory. Under the default `~/.claude`, every project's transcripts and auto memory would be merged into one directory, mixing his game with all his other repositories.

The fix is to set both variables at launch, with a config directory path of his choosing:

```bash
CLAUDE_CONFIG_DIR=/srv/game-config CLAUDE_CODE_PROJECT_DIR_NAME=work claude
```